Super Teacher, an AI tutoring platform for elementary schools, was collaborating with Anthropic to transform how AI serves education at the time of Anthropic's case study. Founder Tim Novikoff said, "We're looking forward to working with Anthropic to build an AI tutor that will fulfill the true promise of this technology—not just generating headlines, but delivering meaningful educational experiences that help every child succeed." His statement described an intention for future work.